**Q: What permissions does an app use to view or edit the Zoom Rooms account profile, as opposed to one room's profile?**

Look for the `account_profile` resource. The Zoom Rooms Account table in the granular OAuth scopes reference of the partner-built Zoom plugin, published in Anthropic's knowledge-work-plugins repository, lists two endpoints for it. Get Zoom Room account profile uses `zoom_rooms:read:account_profile:admin` or `zoom_rooms:read:account_profile:master`. Update Zoom Room account profile uses `zoom_rooms:update:account_profile:admin` or `zoom_rooms:update:account_profile:master`. A single room's profile falls under the `room` resource instead, as in `zoom_rooms:read:room:admin` for Get Zoom Room profile.